The secrets-vault request form at a regional power utility asks three things: which credential the service needs, which permissions it carries, and how it is sent. A developer is filling it in for a small service that reads the results of Claude's security controls.

That service calls the Security posture endpoint of Claude Platform's Compliance API, `GET /v1/compliance/organizations/{organization_id}/security_posture`, and the answers are specific. The credential is a Compliance Access Key, and it has to cover the organization named in the path. For permissions, the key must hold the `read:compliance_org_data` scope or the `read:org_audit` scope, and either one is sufficient. The key travels in the `x-api-key` header:

```bash
-H "x-api-key: $ANTHROPIC_COMPLIANCE_ACCESS_KEY" \
-H "anthropic-version: 2026-10-21"
```

The second header is required as well. The Compliance API also has to be enabled before the service can use the endpoint.